Planning an incremental refresh policy for Power BI is a task that the Claude marketplace plugin Power BI Skills - Automations.app assigns to a dedicated skill. By the listing's description, that planning also takes in the `RangeStart` and `RangeEnd` filters and the validation of partitions. The skill responsible for this work is called `power-bi-incremental-refresh`.